**Moving a live conversation to `claude-mythos-5-2`**

`claude-mythos-5-2` can take over a conversation begun on `claude-mythos-5-1` and keep its earlier reasoning, because Claude Mythos 5.2 reads the thinking blocks that Claude Mythos 5.1 wrote. The compatibility runs one way. Claude Mythos 5.1 cannot read blocks from Claude Mythos 5.2, so in a switch backward the Claude API drops them. The request still succeeds.